Claude Academy's "AI Fluency: Framework & Foundations" course names three key ways in which people collaborate with AI: Automation, Augmentation, and Agency. They are introduced in the lesson that follows the introduction, which explores why AI Fluency matters. That lesson also introduces the framework's core competencies, the "4Ds" of Delegation, Description, Discernment, and Diligence, which form a separate list.